# Decision Guide: Is Pre-Warming the Claude Prompt Cache Worth It?

Pre-warming on the Claude API is a `max_tokens: 0` request that writes a prompt prefix to the cache before real traffic arrives. The trade is simple: pay a cache-write charge now, and get a lower time to first token (TTFT) on the next real request.

**Pre-warm only when all three answers are yes.**

1. Do users notice the latency of the first request? Chat, voice and interactive products qualify. Background jobs do not.
2. Is the shared prefix large enough that a cold write is noticeably slow?
3. Is there a moment ahead of traffic to send the call? App startup, worker boot, post-deploy and the start of a scheduled window all fit.

**Skip it in these situations.** TTL below means the cache entry's time to live.

| Situation | Reason |
|---|---|
| Requests arrive continuously, no more than the TTL apart | The first real request warms the cache and later ones hit it, so the warm call is a pure extra write |
| The prefix is small or below the cacheable minimum | A cold write costs negligible time |
| Each request or user has a different prefix | No shared content exists to warm |
| Many distinct prefixes would be warmed on speculation | Every one is a ~1.25× write, and the cost can outrun the latency saved |

**Decide separately about repeating it.** A scheduled re-warm is needed only when gaps in traffic last longer than the TTL. Real requests that come more often than every 5 minutes keep the cache warm themselves. For bursty traffic with long idle gaps, re-warm just under the TTL, or switch to `ttl: "1h"` and re-warm less often.